**Reading which Claude fallback entry is active, language by language**

Code that saves a conversation's fallback position has to read a number from the state object of the client-side refusal fallback middleware, which is in beta. How that looks depends on the Claude SDK. Java code calls a lowercase method, `index()`. Go code has a pair of methods, `Index()` and `SetIndex()`. C# capitalizes the member as `Index`. Ruby, PHP, TypeScript, and Python all use plain `index`. In each case the object is the SDK's `BetaFallbackState`, which Ruby namespaces as `Anthropic::BetaFallbackState`.